A furniture maker's software team wants an agent that maintains its online configurator. Their wish list: reusable agent setups, rules on what the agent may do, a spending cap per run, and a way into their GitHub repositories. The team lead also wants to know how much of this is still prerelease, since the company buys through Google Cloud.

Claude Managed Agents covers the list, and it is available, sessions included, through Claude Models on Google Cloud (Anthropic managed), the Claude API that Anthropic runs and that customers reach through a Google Cloud project. The wishes line up with agent configurations, permission policies, session budgets and GitHub access.

On maturity, the answer is uniform: apart from sessions, every listed Managed Agents feature on this offering carries a beta label. That includes the four above, along with vaults, outcomes, event deltas and async tools.